A landscaping company's crew leads text an assistant each morning to ask about conditions at their job sites. The developer has been pasting a weather report into the prompt by hand, and it is stale by noon.

Tool use with Claude on Amazon Bedrock replaces the workaround by connecting Claude to an external data source. When a crew lead asks about the weather, the developer's server includes details on how to retrieve current weather data in the initial request to Claude. Claude recognizes that it needs current weather information and asks the server to get it. The server calls a weather API, retrieves the live data and sends it back. Finally, Claude combines the crew lead's original question with the fresh weather data to provide an accurate, current response.